**Q: Deal type in Anthropic's deal-screening skill is just platform versus add-on, correct?**

No, the list is longer than that. The deal-screening skill in the private-equity plugin of the anthropics/financial-services repository gives five deal types: platform, add-on, recap, minority and carve-out. Claude is told to identify the type during Step 1 of the workflow, "Extract Deal Facts", from the CIM (confidential information memorandum), teaser or description that the user provides. Deal type is captured there alongside the other facts, including financials, asking price, seller motivation and whether management is rolling or exiting.